Hannah, a cloud engineer at a game studio, is tidying an AWS account full of keys and roles. Before she touches anything, she wants to know which of them her Anthropic organization's configurations point to, and old chat threads haven't settled it.

The Claude API's beta List External Keys endpoint (`GET /v1/organizations/external_keys`) returns the organization's external key configs, and in its example response the provider details sit in `provider_config`. For the AWS key in that example, the object is:

```json
{
  "kms_arn": "arn:aws:kms:us-east-1:111122223333:key/abcd1234-5678-90ab-cdef-000011112222",
  "type": "aws",
  "region": "us-east-1",
  "role_arn": "arn:aws:iam::111122223333:role/anthropic-cmek"
}
```

Here `type` is `"aws"`, `kms_arn` holds the ARN (the AWS resource identifier) of an AWS KMS key, `region` names the AWS region, and `role_arn` holds an IAM role ARN. Hannah matches `kms_arn` and `role_arn` against her account's resources and marks those as referenced.